Olga's app keeps its "Start session" button greyed out until a background Claude Code process is usable. She needs a reliable signal for "ready" and a cap on how long to wait.

Both come from the promise of `prewarm()`, the alpha function in TypeScript Agent SDK v0.3.282 or later that starts a spare process not yet tied to a session:

```typescript
function prewarm(params?: {
  options?: Options;
  initializeTimeoutMs?: number;
}): Promise<SpareProcess>;
```

The promise resolves to a `SpareProcess` once the spare is ready to claim, so Olga enables her button at that point. `initializeTimeoutMs` sets the longest wait for the spare's initialization and defaults to `60000` milliseconds. If the spare doesn't finish initializing within that time, the promise rejects with a timeout error. `options` is optional and has the same `Options` type that `startup()` takes.